The MCP tunnels API on Claude Platform is what `workspace:manage_tunnels` unlocks for a Workload Identity Federation access token. Tunnels can be created, listed, fetched, and archived. CA certificates can be registered and archived, and the tunnel token can be revealed and rotated. A federation rule made from the create-tunnel modal window in the Claude Console has its `oauth_scope` locked to this value.